**What is `ApiEnum<string, T>`, and why does my C# event handler see it on `Type`?**

*I'm fairly new to the Anthropic C# SDK and expected raw JSON there, like in older samples.*

Those samples target v12, where a union class's `Type` was a `JsonElement`. A union class stands for one of several variants, for example `ContentBlock` or `RawMessageStreamEvent`, and `Type` tells you which variant you have.

In v13 that property is an `ApiEnum<string, T>`. `T` is a new enum with one member per variant, such as `ContentBlockType`. A few unions are told apart by `Name` or `Command` instead, such as `BetaMemoryTool20250818Command.Command`, and those properties changed in the same way. Variant classes are the exception: `TextBlock.Type`, for instance, is still a `JsonElement`.